**Seeing `RejectedExecutionException` on async Claude calls during shutdown. Java SDK. Cause?**

Check whether you close the client while calls are still in flight. With the Anthropic Java SDK, an async call can fail with `RejectedExecutionException` if the client is closed before that call finishes.

The fix is to change the order: wait for your async calls to finish, then close the client. Keep the `CompletableFuture` objects that your requests return, whether they come from `async()` on an `AnthropicClient` or from an `AnthropicClientAsync`. In your shutdown code, let them all complete before you close the client.